**Design note: a streaming interface for a Claude agent that thinks and uses tools**

**Goal.** Show users what a Claude API agent is doing during a long task, while keeping the data needed to continue the conversation.

**Two kinds of streamed material.** Thinking blocks can be streamed, and so can progress updates, a thinking-related feature that also arrives as blocks in the response. The renderer treats the two as separate cases. Since the choice of Claude model determines whether progress updates are written, the layout must still work when none arrive. The handling of responses that stop early is part of the progress update rules and needs its own test case.

**Display versus storage.** Thinking blocks involve both summaries and signatures, and they can be returned to the API in subsequent requests. We therefore keep two representations: what the screen shows, and a stored copy of the blocks as received. The stored copy is the one used when building the next request, so nothing depends on reconstructing a block from rendered text.

**The tool loop.** The agent alternates between Claude's tool requests and our tool results. Thinking operates within that loop under rules for four matters: the blocks that go back to the API, changes made during a turn, tool choice, and the places where thinking shows up. The renderer will not hard-code a position for thinking until that last rule has been confirmed, and the request builder selects from stored blocks according to the first.